Lens Studio is the name of a plugin listed in the Claude marketplace. Its listing describes it as an agentic AI system that helps users build, debug, and generate Lenses for Snapchat and Spectacles. The user works with it through natural language interactions, and the listing says that it brings intelligent AR (augmented reality) development assistance directly into the user's workflow.